**With `fallbacks: "default"`, who chooses the backup model, and where do I put its effort level?**

Anthropic chooses. In server-side fallback (beta, header `server-side-fallback-2026-07-01`), default routing looks at the category of the safety-classifier refusal and picks a model from routing that Anthropic defines for each requested model. That routing can change over time.

There is nowhere to put an effort level for the backup, because `"default"` is a plain string with no entry attached. When you need control over a fallback model's settings, send a list that names the models, and set values on the entries.

Default routing also makes a single hop. Should the chosen model decline as well, the API tries nothing further and returns that second refusal as the response.